A front-end developer for a cosmetics brand is watching the assistant's reply arrive bit by bit and has two questions. Where do the displayed components get tied to the records of the session, and which code deals with data that has only partly arrived? The assistant is the shopping agent from Anthropic's repository anthropics/commerce-agents.

Both questions lead to `enrichment.py` in the `shopping_agent` package, under `shopping-agent/core`. The module joins the built-in components to session records, and it handles partial payloads while streaming.

A neighboring module helps in reading it: `tools/presentation.py` holds the payload schemas for the built-in presentation tools. Both belong to the part of the package that a deployment consumes as is.